Forty test lots looked fine when an auction house tried its cataloging prompt. With thirty thousand lots going through Claude each season, staff now find entries in which the condition note is missing or the category follows a different pattern. The prompt handles classification, condition summary and sales copy all at once.

Inconsistency errors across a scaled workflow are the problem that prompt chaining addresses on Claude Platform. Chaining means breaking a complex task into smaller, consistent subtasks and writing a prompt for each. The errors drop because any one prompt covers just a single subtask. The auction house would send Claude one prompt that classifies the lot, a second that summarizes its condition and a third that writes the copy. Chaining reduces these errors; it is not a promise that they disappear entirely.